**Tutorial: a terminal viewer for one Claude Managed Agents turn (Python SDK)**

This script sends one request to an existing session and prints the reply as it arrives. It assumes that `client` is an `anthropic.Anthropic()` instance and `session` was created beforehand.

```python
with client.beta.sessions.events.stream(session_id=session.id) as stream:
    client.beta.sessions.events.send(
        session_id=session.id,
        events=[{"type": "user.message", "content": [{"type": "text", "text": "Summarize the README"}]}],
    )
    for event in stream:
        if event.type == "agent.message":
            for block in event.content:
                if block.type == "text":
                    print(block.text, end="", flush=True)
        elif event.type == "session.status_idle":
            print("\n--- Agent idle ---")
            if event.stop_reason.type != "requires_action":
                break
        elif event.type == "session.status_terminated":
            print("\n--- Session terminated ---")
            break
```

**Order of calls.** The `send` sits inside the `with` block on purpose. This arrangement is called stream-first: the stream is opened, the `user.message` goes out while it is live, and only then does `for event in stream:` begin.

**Showing text.** An `agent.message` event carries a list of content blocks. The inner check selects blocks of type `"text"` and prints each `block.text` with `end=""` and `flush=True`.

**Stopping.** Idle does not always mean done. A stop reason of `requires_action` signals that the session needs something from the client, so the loop continues. Every other idle stop reason ends it, as does termination.

**What to add next.** As written, the viewer cannot supply what a waiting session needs. Add a branch for `agent.tool_use` and `agent.mcp_tool_use`, the tool calls that may need a confirmation, and one for `agent.custom_tool_use` if the agent has custom tools. Wrap the streaming in reconnect logic as well, since a stream can end before the turn does.